**Once I follow the steps to stop an agent's grant access, is it fully locked out, along with whoever built it? Trying to understand the gaps.**

There are three gaps to know about with workload authorization grants (beta) in self-hosted Claude Managed Agents.

Removing the MCP server's entries and toolsets makes new calls under the grant fail, yet a call already in progress can still complete.

Until every one of your servers has restarted, a token that a server holds works again if the entry is put back.

Finally, the procedure targets the agent and leaves its author unaffected. That person can still use other agents that the authorization server allows.